scripts/ledger.py is the bookkeeping script of `/math-proof:siege`, kept in the skill's own folder within the math-proof plugin for Claude Code. It is normally run as:

```
python3 ${CLAUDE_SKILL_DIR}/scripts/ledger.py
```

If that placeholder was not filled in, the skill uses `${CLAUDE_PLUGIN_ROOT}/skills/siege/scripts/ledger.py`. Should that be unfilled too, it runs a Glob for `**/skills/siege/scripts/ledger.py` under ~/.claude and uses the absolute path found, choosing the newest when several match.